Ravi patched his company's linting plugin in a local folder and wants to try it. He starts Claude Code in a terminal with `--plugin-dir` pointing at the folder, and his copy is refused with this message:

```
--plugin-dir copy of "<name>" ignored: plugin is locked by managed settings
```

The cause is `enabledPlugins` in the managed settings that his organization controls. A plugin whose id appears there has the highest precedence when plugins share a name. Claude Code doesn't load a `--plugin-dir` copy whose manifest name matches the name part of that id, the part before the `@` in `name@marketplace`.

The lock holds whichever value the entry has. An id set to `true` blocks Ravi's copy, and so does an id set to `false`, so an administrator switching the plugin off in managed settings would not free the name.